A backend developer, Selin, listed a few container commands in her project's Claude Code settings so that they would be excluded from the sandbox. On her new work machine, which has administrator-managed settings, her list has no effect.

Her list lives in `sandbox.excludedCommands`, and Claude Code 2.1.282 (September 24, 2026) changed when that setting accepts entries from project and local settings. Such entries were ignored in either of two situations:

- Managed settings or `--settings` set `allowUnsandboxedCommands: false`.
- Managed settings set `allowManagedDomainsOnly: true`.

The first condition can come from two places, while the second counts when it is managed. Selin should ask her administrator whether either value is in force and check what is passed with `--settings`. Moving the entries from project settings to local settings will not help, since both are ignored.